One of Anthropic's cases against a gardening advice chatbot closed three days after it arrived, before anyone on the team had answered. The developer's internal page shows only the word "closed", so nobody knows whether a deadline was missed.

The explanation is in a field that the page isn't showing. In the Safety Cases API, a beta part of the Compliance API, a closed Safety Case has `status.type` set to `closed`, and `status.reason.type` gives the cause:

| Value | Meaning |
| --- | --- |
| `responded` | Anthropic has your response. |
| `window_ended` | No valid response reached Anthropic within 7 calendar days of `created_at`. |
| `ended_by_anthropic` | Anthropic ended the Safety Case before that. |

An unanswered case that closed on day three matches `ended_by_anthropic`. Anthropic can add close reasons, so the page should also display values it doesn't recognize.